A developer building a browser-based code review panel wrote his own renderer for Claude API streams. It assumes each content block delivers some text before closing. One day a block opens and closes with nothing in between, and the panel draws an empty bubble in the middle of a reply.

His requests use server-side fallback, a beta (header `server-side-fallback-2026-07-01`) that retries a refused request on another model in the same call. The empty block marks a handover partway through the stream, which follows this order:

1. `content_block_stop` closes the open block, for example at index 0.
2. `content_block_start` at index 1 delivers a block of type `fallback`.
3. `content_block_stop` closes index 1, with no deltas sent.
4. `content_block_start` at index 2 opens a new block, `{"type":"text","text":""}`.

His renderer should read the `fallback` block from its start event, skip the bubble, and carry on with the new text block.